When output should start with the data itself and hold to a fixed layout, a Claude API developer can write the first piece of that layout on Claude's behalf. Placed in the `Assistant` turn, this text leaves no room for a friendly introduction and commits the reply to the structure already begun. The name for this is prefilling Claude's response. Check the model before relying on it, because prefilling is not supported on Claude Mythos Preview or on Claude 4.6 and later models.